**Q: Sane default model for an agent on the Claude API? No benchmarks yet, just need somewhere to begin.**

For most agent workloads, begin with the newest Claude Opus model and leave effort, the level that influences how much the model thinks, at its default. Treat that as a baseline: measure it on your own workload, recording the score and the cost per completed task, so that later candidates have something to be compared against.

One check comes before you branch out to other models. Some of them, Claude Fable 5.2 for example, have data retention requirements, so look up a model's requirements before you send it a trial request.